Internal policies on Claude for Work usage may exist within an organization that holds a Team or Enterprise plan. The organization sets these rules itself for how its members use the plan. For guidance on them, members should refer to their Primary Owner, the person designated by the organization to manage Work accounts and the data associated with them.